A mismatch between a Claude Managed Agents session's reported cost and the sum of its threads' costs is expected. The session total additionally covers session running time, and rounding happens independently for each figure, so the two sides need not agree. For the real total, rely on the session figure, which is authoritative. For a thread-by-thread view, consult the `list_cost` and `active_seconds` values in each thread's `usage`.